**De-fluff pass: what gets cut, and how often**

The de-fluff pass removes three kinds of text from a change proposed during eval hill-climbing of a Claude-powered app: platitudes, restatements of default behavior, and advice with no operational content. "Be careful" and "think step by step" are typical of the last kind. The pass happens before the change is applied. It recurs in every round, because fluff accumulates one reasonable-sounding sentence at a time.